The smallest new Claude model at low effort missed the quality target on a pharmacy-inventory chatbot's eval. Now its developer is stuck: raise the effort on that model, or switch to a stronger one?

That dilemma comes from the starting point. In a Claude API cost search over model tier × effort, the weakest tier at low effort is the bottom-left corner. A fail there leaves two uphill directions, higher tier and higher effort, and nothing tells them apart short of probing both.

The staircase walk enters at the top-left corner instead: the highest cost-plausible new-generation tier at low effort. A pass against the pre-registered quality floor drops the rest of that row and steps down a tier. A fail presumes that lower tiers also fail at that effort and steps right. The presumption assumes quality rises with tier at fixed effort, and where that bends, the walk mis-prunes.